apt reads repository keys as a non-root user, so a Claude Desktop signing key readable by root alone would cause `apt update` to stop with `is not signed`. Running `sudo chmod a+r /usr/share/keyrings/claude-desktop-archive-keyring.asc` opens the file to every user. During setup of the beta Claude desktop app on Linux, this problem surfaces early, when `gpg --show-keys /usr/share/keyrings/claude-desktop-archive-keyring.asc` prints `Permission denied`; that same `gpg` command should be repeated once the permissions are changed.